Every few days, the chat assistant on a museum's guided-tour site stops responding in the middle of a conversation. The logs show the cause: the booking function received a malformed date, raised an exception, and took the whole Python process down with it.

In a hand-written tool-use loop on the Claude API, a failing tool is a normal event, whether the cause is a bad date or a calendar refusing an oversized guest list. The fix is to catch the error and report it to Claude. The report goes in a `tool_result` block, the block that answers Claude's `tool_use` request, with the error message as its content and `is_error: true` set:

```python
tool_results.append(
    {
        "type": "tool_result",
        "tool_use_id": block.id,
        "content": str(exc),
        "is_error": True,
    }
)
```

Here `block` is the `tool_use` block and `exc` is the caught exception. The loop keeps running and the visitor gets a reply.